Should the release engineer at a tabletop-game publisher be paged at night because the newest build of the rules-lookup plugin did not clear its check? Editors depend on the plugin each morning.

No page is needed for their sake. In a release pipeline built on Claude Platform's Plugins API, the plugin is already pinned when a new build arrives, so members keep the served version while the build's content scan blocks it.

The follow-up fits ordinary runs. To check again, a later run skips the upload and starts at the step **Check the new version's scan**, using the version ID kept from the earlier run. Any upload, including a fix, goes out as the next build, and later builds can still be uploaded in the meantime. After a later build is promoted, the pipeline stops checking the blocked one.